**Q: Someone told me "Claude Quickstarts" is just a getting-started article. True?**

No. Claude Quickstarts is Anthropic's collection of deployable applications built with the Claude API, and it lives on GitHub at https://github.com/anthropics/claude-quickstarts. What you get there are applications you can deploy, which makes the repository the place to look when you want to see the Claude API at work inside a whole app. Other needs have other homes. Step-by-step lessons on building with Claude are in the courses at https://academy.claude.com/courses, and replicable code samples and implementations are in the Claude Cookbook at https://platform.claude.com/cookbook.